`fallbacks: "default"`, a server-side fallback setting in the Claude API, does not carry a request with a structured outputs schema from Claude Mythos Preview or a model numbered 5.5 or lower over to a later model. A model alias doesn't do so either. The setting in question looks like this:

```json
{
  "fallbacks": "default"
}
```